**Q: LTI events in the Claude compliance feed: which ones exist, and why is there an `lti_platform_updated` that none of our admins remember doing?**

Your admins wouldn't remember it, because that type records work by Anthropic staff. The Claude Compliance API's `GET /v1/compliance/activities` endpoint has four LTI activity types:

- `lti_launch_initiated`: an LTI launch was initiated.
- `lti_launch_success`: an LTI launch completed successfully.
- `lti_platform_created`: Anthropic staff created an LTI platform integration on behalf of an organization.
- `lti_platform_updated`: Anthropic staff updated an LTI platform integration on behalf of an organization.

To pull only the staff updates, filter by type:

```
GET /v1/compliance/activities?activity_types[]=lti_platform_updated
```